**Q: I'd rather not maintain a shell script for launching sandboxes. Can my own application pull sessions off the self-hosted queue?**

It can. Claude Managed Agents (beta) has a poller in three SDKs that replaces `ant beta:worker poll --on-work` for claiming work:

- Python: `work.poller()`
- TypeScript: `new WorkPoller()`
- Go: `environments.NewWorkPoller()`

The poller watches the environment's work queue and hands your code each session it claims. Starting the sandbox is left to you, whether through `docker run` or a launcher of your own. Because your code now stands between the claim and the worker, you also forward the work item's secret, the credential Anthropic issues for that session, so the worker can authenticate.